A script that lists API keys through the Claude Admin API with a Console Admin API key cannot reuse that key to create a service account (`svac_...`), register an OIDC federation issuer (`fdis_...`), or manage a federation rule (`fdrl_...`). Swapping in a personal key or a service account key does not help, since those endpoints reject them too. The script must instead send, in the `authorization: Bearer` header, an access token that has the `org:admin` scope.